**Evaluating a plugin without its MCP service**

A Claude Code plugin whose skills call MCP tools can be tested even when the real service is absent. You write the response each tool should give Claude as the body of a Markdown file, one file per tool. These mock files are grouped in a folder named after the server as it appears in the plugin's MCP configuration. For one case, place them in the case's `mocks/` directory. For the whole suite, `claude plugin eval` (v2.1.269 or later) reads them from `evals/mocks/<server>/<tool>.md`.